An online course provider discovers a Tunnels API key in a repository that contractors can read. It runs several research preview MCP tunnels in Claude Enterprise. One tunnel's page shows a **Beta token**, and another says "This is a beta tunnel." Is revoking the key enough?

It is only the start. An Owner revokes each active key on the **Tunnels** page with **Manage keys** under **Tunnels API**. After that:

1. Treat each tunnel's Beta token as exposed. An Owner rotates it, which disconnects the tunnel clients that use it, and contacts the Anthropic account team.
2. For a tunnel marked "This is a beta tunnel," follow the beta tunnel steps. Besides revoking keys, an Owner removes each custom connector pointing at the tunnel domain and archives the tunnel permanently, and you notify the account team.
3. Check each tunnel.